**Q: If I hit Ctrl+C on the Zoom Video SDK Linux example bot, doesn't it just die on the spot without cleaning up?**

It doesn't. The bot in the Zoom plugin's session-join example registers a single handler for both `SIGINT` and `SIGTERM`. That handler calls `delegate->stop()` on the bot's event listener and quits the GLib main loop, so `main()` continues into its normal cleanup and Ctrl+C ends the program in an orderly way:

```cpp
void signalHandler(int signum) {
    printf("\nReceived signal %d, cleaning up...\n", signum);
    if (delegate) {
        delegate->stop();
    }
    if (g_loop) {
        g_main_loop_quit(g_loop);
    }
}
```

Registration happens in `main()` with `signal(SIGINT, signalHandler);` and `signal(SIGTERM, signalHandler);`.